# Questions and Answers on the Limits of cold-call-prep

*What is cold-call-prep for, and when does it apply?*
It is a skill in the Law Student plugin of Anthropic's anthropics/claude-for-legal repository that rehearses a student for in-class questioning. It is intended for moments when a user points at assigned reading or says something like "prep for class tomorrow", "cold call [case]" or "what might [professor] ask on". Its argument may be a case name, pasted case text, or a path to the reading.

*Why rehearse at all?*
The skill's own argument is that "Cold-calling lives or dies on preparation." A professor has been through the case dozens of times and already knows the questions. The student has been through it once.

*Can a student skip the reading and use the skill instead?*
No. The skill describes itself as a test that the student actually read the case, and it denies being a replacement for reading.

*What if Claude is unfamiliar with the case?*
The skill directs Claude to admit that it has no reliable read on the case and to ask for the text or the casebook treatment. Claude must also warn that without that material its questions are educated guesses.

*Will it help with a student's own lease or parking ticket?*
Not with advice. Under the skill's real-matter check, a question that sounds like a real situation instead of a hypothetical means Claude stops. The scripted response says, "I can't give you legal advice, and you can't give it either — you're not a lawyer yet." Claude may still explain the general legal concepts involved, with the caveat that "that's study, not advice."